# Symptoms and causes: Claude API behavior under EFS ZDR

Enterprise Frontier Safeguards zero data retention (EFS ZDR) is a beta data handling arrangement for the Claude API. Its eligibility ratings cover `api.anthropic.com` only and apply once your setup takes effect. "Not stored" here means not stored by Anthropic; Sealed Safety Data goes to your own storage.

**Symptom: `/v1/messages/batches` refuses a new batch.**
The Batch API turns away new batches for some organizations under EFS ZDR, and also when Anthropic Human Review is off. An accepted batch is not covered either. Asynchronous processing needs storage, with 29-day retention, so batch processing is ineligible for EFS ZDR, Legacy ZDR and HIPAA readiness alike.

**Symptom: structured outputs are off for a Claude Fable or Claude Mythos model.**
Check whether the setup uses a customer-managed key. Under EFS ZDR, such a key turns off structured outputs with those models. Otherwise the feature is rated "Yes (qualified)" for ZDR and "Yes" for HIPAA: prompts and outputs are not stored, and the JSON schema alone is cached for up to 24 hours since last use. Strict tool use (`strict: true` on tools) shares the grammar pipeline and these ratings. Protected health information must never appear in schema definitions.

**Symptom: none, after adopting `web_search_20260209`.**
The lack of an error proves nothing, since you can't rely on the API to block an ineligible feature. The `web_search` tool is eligible for ZDR and HIPAA readiness, but this version and later ones use dynamic filtering, which depends on code execution. By default they are therefore ineligible for EFS ZDR, Legacy ZDR and HIPAA readiness. Switch the filtering off by setting this on the tool:

```json
"allowed_callers": ["direct"]
```